**Q: I'm on a Claude subscription. When does the Claude Code advisor stop working?**

January 5, 2027 UTC. That date applies to Claude subscriptions and to Anthropic Console accounts. The advisor, the second model that Claude consults at key moments during a task, is deprecated and turns off then.

One exception exists within this group: Enterprise organizations billed through AWS Marketplace have a later date, January 20, 2027 UTC. An individual subscriber or a Console account should therefore plan around January 5, while an Enterprise organization should check whether its billing goes through AWS Marketplace. Claude Platform on AWS and Claude Models on Google Cloud (Anthropic managed) have their own rule, January 20, 2027 UTC with Claude Code v2.1.353 or later.